**Troubleshooting: the helpline is busy and no one has answered yet**

*Situation.* You contacted a crisis helpline, perhaps one listed in Claude's crisis support banner, and you are waiting to speak with a responder.

*Cause.* Demand at helplines is sometimes high, and high demand can produce wait times.

*What you can do.*

1. Stay on the line until a responder picks up.
2. Switch to another way of reaching out. Many helplines run text and online chat in addition to phone support, so chat may be an option if you started with a call. Any channel that feels comfortable to you is fine.
3. Try a different helpline. The directory at claude.findahelpline.com lists several options for most locations.
4. Use the waiting time to work on a safety plan. This optional digital tool, provided by the nonprofit Koko, guides you through a short personal plan covering your warning signs, things that help you cope, people you can reach out to, and ways to make your surroundings safer. It takes about five minutes and can be filled in while you wait.

*Contacting a helpline again.* Reaching out more than once is okay. Some services have guidelines about how often people get in touch, and you can ask a responder about their approach once you are connected.

*Limits.* The safety plan does not replace crisis support, so keep trying to reach a helpline if you are in crisis or thinking about hurting yourself right now. If you are in immediate physical danger, injured, or facing a medical emergency, contact emergency services (911 in the US or Canada, 112 in much of Europe) or go to the nearest emergency room.